**Subscription test configs for the MCP Inspector**

`test-servers/configs/subscriptions-legacy-http.json` and `test-servers/configs/subscriptions-modern-http.json` are configs for the composable test servers in the MCP Inspector repository. The first reproduces resource subscriptions on the legacy protocol era (before MCP revision 2026-07-28), and the second on the modern era (as of that revision). The legacy config additionally serves `update_resource`, a tool that lets you drive the notification round-trip yourself. With the test servers built, start one from the repo root:

```bash
node test-servers/build/server-composable.js --config test-servers/configs/subscriptions-legacy-http.json
```

Add the URL printed on stderr to the Inspector with the matching Protocol Era.